**Printing where a set of connectors is attached**

To see the Slack channels and workspaces that hold a Bundle (Claude Tag's named set of access), pass the Bundle's ID, which starts with `capp_`, and iterate; the Python SDK requests more pages as needed.

```python
import anthropic

client = anthropic.Anthropic()
targets = client.beta.organization.claude_tag.bundles.targets.list("capp_011CZkZjLP1cWxj5EtMmdgbq")
for target in targets:
    print(f"{target.id}: {target.type}")
```

Treat the output as partial, since it omits some of Claude's access. The attachments are called targets, and `bundles.targets.list` belongs to the beta Claude Tag API for Claude Enterprise organizations.